`"permission_policy": {"type": "auto"}`, placed in `default_config` on the agent toolset, means that a tool call in Claude Managed Agents (beta `managed-agents-2026-04-01`) can pause for approval. If nobody is watching the run, the answer to a paused call should be `deny`. Answering `allow` to every paused call is never right.

```json
{
  "type": "agent_toolset_20260401",
  "default_config": { "permission_policy": { "type": "auto" } }
}
```